**Q: A colleague told me plugins live in `cowork_plugins`, but I can't find that folder in my fresh install of Claude Desktop on third-party (3P). Is something broken?**

Probably not. The app creates the folder on the first plugin install, so it won't exist before then. Its path is `local-agent-mode-sessions/.../cowork_plugins/` within the application-data directory, the `Claude-3p` folder, which means it is nested below `local-agent-mode-sessions/` and not at the top level.

The folder holds both plugins that the user installed and plugins that the organization provisioned. In Claude Desktop 20.10192.0 or later, it also keeps up to 20 earlier versions of each plugin that the user uploaded.